**Q: If my connection drops while Claude is waiting on a permission prompt, is that prompt lost? I'm using the Agent SDK in TypeScript and would rather not restart everything.**

You can get it redelivered. Version 0.3.195 of the Claude Agent SDK for TypeScript added `Query.reinitialize()` for recovery after a transport gap, which is a break in the connection that carries the session's messages. The method re-sends the initialize control request and redelivers pending permission and dialog prompts.

Call it on your `Query` object once the transport is back:

```ts
// q is the session's Query object
q.reinitialize();
```

Any permission or dialog prompts that were still pending are then delivered again, so your app can answer them. The method requires 0.3.195 or later.